**Which plugin was submitted, and where does the submission stand?**

To learn which plugin someone asked to list in the public plugin directory, read the record of the submission's creation; to learn the state an update left the submission in, read the update record. Both come from `GET /v1/compliance/activities` in the Claude API. The creation record, `platform_plugin_directory_submission_created`, names the plugin in `plugin_name`. The post-update state is the `status` string on `platform_plugin_directory_submission_updated`.